Does the cluster run SPIRE? The answer points a Kubernetes team to its federation option for the Claude API. Without SPIRE, pods can authenticate using native projected service-account tokens, the approach known as WIF (Workload Identity Federation) with Kubernetes. With SPIRE, pods present JWT-SVIDs, the signed tokens SPIRE issues, and the same approach applies to virtual machines and bare-metal hosts wherever SPIRE Agent is running. That approach is WIF with SPIFFE.